**Q: My claude-code-playground entry needs a few packages. Where do the dependencies go, a shared manifest at the top of the repo?**

They go inside your entry's own folder. Entries in anthropics/claude-code-playground, which Anthropic staff add in the private source repository, must be self-contained. Each entry carries its own dependencies, instructions and licensing notes inside its folder. An entry does not add dependencies, package manifests or tooling at the repository root, so a shared top-level manifest is not allowed under CONTRIBUTING.md. The folder in question is the one created at the start of the process, when `_template/README.md` is copied into a new folder under the right directory.